**Getting Claude to look closely at fine detail**

Button labels, line numbers, tab titles, status-bar text and sidebar file names can be too small to read in an ordinary screenshot. A question about details like these leads Claude Opus 5.5, and other models with this computer use action, to inspect the area at full resolution. When that closer look does not happen, narrow the question: name a particular element or region, since asking about the whole screen is less effective. The action involved is `zoom`, in the Claude API's `computer_toolset_20260801` toolset.